An IDE vendor's platform engineer, Kofi, runs an application that handles the model provider for every session it launches. He needs his model choices to reach Claude Code even on customer machines where an administrator's policy would normally cause host-supplied settings to be ignored.

The TypeScript Agent SDK covers this case. The `managedSettings` option carries policy-tier settings from the host process, and it usually follows merge rules: it is ignored unless the admin sets `parentSettingsBehavior: 'merge'`, and merged values go through a restrictive-only filter. When the host sets `CLAUDE_CODE_PROVIDER_MANAGED_BY_HOST`, three keys are read straight from the payload instead:

- its model configuration, on Claude Code v2.1.222 or later
- `modelPricing`, when no managed source sets it, on v2.1.246 or later
- its `ENABLE_TOOL_SEARCH` env entry, on v2.1.247 or later

The SDK version tracks the bundled Claude Code version, so Kofi needs the SDK release with the same patch number or later.